The ngrok-setup skill belongs to the Ngrok Agent Skills plugin in the Claude marketplace. It gets a user authenticated and ready to use ngrok on whatever surface the task needs, where a surface is the agent CLI, an SDK, or infrastructure-as-code. The skill detects what is already installed and walks the user through the authtoken step, which is done one time.